Having missed a design review, a product manager named Kenji asks Claude Desktop to summarize what was said in the meeting. The request ends in a permission error, even though Claude can see the meeting itself.

The standard scopes of the local Microsoft 365 connector include `OnlineMeetings.Read`, which reads the user's online meetings. Reading meeting transcripts takes an optional scope, `OnlineMeetingTranscript.Read.All`, which requires tenant-admin consent. Until it is granted, transcript requests return a permission error. Kenji's administrator first grants admin consent in Microsoft Entra and then lists the scope in the `scope` field of the connector's `managedMcpServers` entry, together with the standard scopes to keep. Listing it before consent makes Microsoft Entra refuse the whole token request with `AADSTS65001`.